About 10 seconds is the usual time it takes for a third-party app's new Claude calls to stop once its link to a Claude Console organization is removed. The organization still pays for calls that were in progress at that moment, since they run to completion. Earlier usage isn't erased and remains in Usage and Billing, while restoring the link takes a fresh approval. This is how unlinking behaves in linked billing, which is in beta.